Developers building against the Claude API in an interactive Claude Code terminal session gained documentation search on December 16, 2026, provided they were on Pro, Max or Ultra. Version 2.1.349 supplied it through a plugin that came built in and that looks through the Claude API docs while you work. That plugin was called Claude Platform, and the `/plugin` command was the place to switch it off.